**Q: Do I need to make a separate destination bucket for S3 Inventory when setting up EFS storage? That's how I've usually done it.**

Not here. The setup file for customer-owned storage in Enterprise Frontier Safeguards (EFS, beta) keeps the reports in the same bucket. Amazon S3 delivers daily S3 Inventory reports for `slab/` and `media/` under `inventory/`. Two further reports cover those same prefixes under `safeguards-data/`, and they land in `safeguards-data/inventory/`.

The permissions and the cleanup are already handled. The bucket policy lets Amazon S3 deliver the reports, and a lifecycle rule expires them after 14 days, so a report from last month will no longer be there.